**Q: We log a trace URL for each Claude Managed Agents session, copied from a PHP example with `default` in the path. Our API key belongs to another workspace. Does that matter?**

Yes. A session's trace lives at `https://platform.claude.com/workspaces/default/agents/sessions/{session_id}`, and the `default` segment applies to a key in the Default workspace. When the API key is in any other workspace, replace `default` with that workspace's ID. With the PHP SDK, the session ID is `$session->id` on the object that `$client->beta->sessions->create()` returns:

```php
$workspace = 'default'; // use your workspace ID if the API key is not in the Default workspace
echo "Trace: https://platform.claude.com/workspaces/{$workspace}/agents/sessions/{$session->id}\n";
```

The rest of the path stays the same.